"Remote session" is the Compliance API term that covers Cowork sessions started on claude.ai web or mobile and Claude Tag sessions started in Slack. Such sessions run in the cloud, in environments that Anthropic manages. Claude Tag has an additional option, since its sessions can also run on a self-hosted runner pool. The remote session endpoints return the transcripts, and like all content endpoints they serve Claude Enterprise data only.